**Q: Before I run `quickdesign init`, I'd like to know what it actually does on my machine. Can you walk me through it?**

The bootstrap command of the QuickDesign CLI (@quickdesign/cli) performs three steps, and each can be skipped independently.

1. **Doctor.** It checks for `ffmpeg` and `ffprobe`, which multi-segment video pipelines need. If they are missing, it warns and prints install hints, but it never blocks.
2. **Skill install.** It copies the bundled Claude Code skill into `~/.claude/skills/quickdesign/`. Existing files are protected, because it refuses to overwrite them unless you pass `--force`.
3. **Auth login.** It opens a browser handshake to log you in, and falls back to pasting in the terminal.

The flags `--no-doctor`, `--no-skill` and `--no-auth` skip the corresponding steps.